A finance lead at a small design agency asks the IT administrator for a current roster of everyone who belongs to the company's Anthropic organization. The administrator has been keeping a spreadsheet by hand, and it is already out of date.

The Claude API has an endpoint for this job: List Users, called with `GET /v1/organizations/users`. It lists the organization's members and belongs to the beta organization endpoints of the Claude API.

```bash
curl https://api.anthropic.com/v1/organizations/users \
    -H 'anthropic-version: 2026-10-21' \
    -H "Authorization: Bearer $ANTHROPIC_API_KEY"
```

Each member in the response's `data` array comes with an ID, name, email, role and the time they joined, so the administrator can rebuild the roster from the response. Results arrive in pages, 20 members by default, so a larger organization takes more than one request or a higher `limit`.